**Declining a bread recipe in character**

A user of an AWS support chatbot asks for a bread recipe, and the bot turns the request down politely while still speaking as a support specialist. This is how Claude on Amazon Bedrock handles an off-topic question once it has been cast as an AWS cloud support specialist whose job is to answer queries about cloud hosting on AWS. The behavior follows from the role given in the system prompt, sent through the `system` parameter of the `converse` call.